User-facing text, meaning what a person can read while an agent works, is sometimes sparse with Claude Fable 5.2. Across a long sequence of tool calls, the model may write little of it. The model might also make its first tool call without first saying what it is about to do. How much this matters depends on the product: frequent updates are most important in interactive settings.